**Decision guide: choosing an event and an action for a hookify rule**

Writing a rule for hookify, the hook-creation plugin in Anthropic's claude-plugins-official repository, involves three choices in the rule file's YAML frontmatter: the `event` to watch, the `pattern` to match and the `action` to take.

**Which activity should the rule watch?**

- If the concern is a Bash tool command, choose `bash`.
- If it involves the Edit, Write or MultiEdit tools, choose `file`.
- If the check should run when the agent wants to stop, as completion checks do, choose `stop`.
- If the rule should apply when the user submits a prompt, choose `prompt`.
- If every event should be covered, choose `all`.

**For a Bash rule, is the target a dangerous command or a specific tool?**

The plugin's `/hookify` command file suggests a pattern for each case. Dangerous commands are covered by the first line and specific tools by the second:

```
rm\s+-rf|chmod\s+777|dd\s+if=
npm\s+install\s+|pip\s+install
```

**Should a match be allowed to proceed?**

Use `warn` to show the rule's message while allowing the operation; it is the default action. Use `block` to prevent the operation.

**What if blocking turns out to be too strict?**

The choice can be revised in the rule file. Change `action: block` to `action: warn`, or keep the block and adjust the pattern so that it is more specific. The revised rule applies from the next tool use.